**`inline[0]` in `plugin_errors`**

`inline[0]` is an example of a positional tag in the `plugin` field of a `plugin_errors` entry on `SDKSystemMessage`, the TypeScript Agent SDK's init message (declared in Agent SDK v0.3.283 or later). The tag replaces the plugin name when a directory or archive from your `plugins` option itself fails to load, for instance because the path doesn't exist or the manifest is invalid. Match such an entry to your option through its `path` field. That field appears only in this case and is absolute, with relative paths resolved against the `cwd` option.